**SEP-1686 (Tasks): what requestors log and track**

SEP-1686 (Tasks) is the Model Context Protocol (MCP) proposal, created 2025-10-20, behind the experimental tasks feature of the `2025-11-25` specification. It gives logging advice to requestors, the parties that send task-augmented requests, as well as to receivers. A requestor SHOULD log task lifecycle events for debugging and audit purposes. It SHOULD also track task IDs together with the operations associated with them. A task ID is the identifier used to query a task's state and results. The proposal is preserved as a historical record and does not reflect later protocol changes.